**Q: There's a switch called "Allow API keys and sign-ins from any organization." It seems like the quickest way to get my Console key working in Claude Code cloud sessions. It only affects my sessions, doesn't it?**

It affects far more than that, so turning it on isn't recommended. Enabled for the claude.ai organization that runs your sessions, the setting lets Claude Code cloud sessions use any organization's keys. Everyone in the organization then loses the security protection that blocks other organizations' credentials. Affected products include:

- Claude Code cloud sessions and cloud scheduled tasks
- Cowork cloud sessions that a person, a schedule, or a trigger starts
- Claude Tag in Slack
- Code execution in Claude chats

If your **Capabilities** page shows **Trusted organizations for sandboxes**, that list allows only the organizations you name.